**Q: Am I right that co-hosts have to be assigned before a Zoom meeting begins if I'm following the Zoom plugin's automation approach?**

A: You are. The Meeting Automation guide in the Zoom plugin, a partner-built Claude plugin in Anthropic's knowledge-work-plugins repository, notes that co-hosts must be set before the meeting starts. It adds them by patching `/v2/meetings/{meetingId}` with two settings. The first, `alternative_hosts`, is a single string of email addresses joined by semicolons. The second, `alternative_hosts_email_notification`, is set to `true`.

```javascript
async function addCoHosts(meetingId, emails) {
  // Co-hosts must be set before meeting starts
  await axios.patch(
    `https://api.zoom.us/v2/meetings/${meetingId}`,
    {
      settings: {
        alternative_hosts: emails.join(';'),
        alternative_hosts_email_notification: true
      }
    },
    { headers: { 'Authorization': `Bearer ${accessToken}` }}
  );
}
```